# Timeline: one MCP tunnel, from two hosts to a host and a cluster

The entries below trace an illustrative Claude Enterprise MCP tunnel. An install is one copy of the tunnel stack on a host or cluster.

**Start.** The tunnel runs on two Docker Compose hosts. Setup issued the server certificate on the first host (the one set up first), and the added host holds a copy. The team sets an alert on the certificate expiry date of both hosts, since requests fail when a copy expires.

**About 60 days later.** The first host renews the certificate. It is the only host that does so for a setup-issued certificate, so the team copies the new one to the added host. Had the team issued the certificate itself, it would have renewed it on each host.

**A cluster becomes available.** The team wants it to take over from the added host. Moving works by adding an install at the destination and then removing the old one.

**The cluster joins.** Three steps apply:

1. The team meets the Helm prerequisites, including the cluster's IP allowlist entry and outbound connections.
2. It chooses `gateway.replicaCount`. All installs may total at most three tunnel clients, one per pod or host, and the two hosts use two of them, so the count is 1 in place of the default 2. An existing cluster whose count changed would need the change applied, but there is none here.
3. It follows the Helm setup from start to end, from a new directory, with that count.

**The old install leaves.** The team removes the added host's install and leaves the tunnel and its connectors in place.